**Worked example: will prompt caching help a Claude Haiku 5.5 invoice tagger?**

An accounting tool tags invoices with Claude Haiku 5.5 (`claude-haiku-5-5`). Each call repeats the same instructions and category list, and the team wants to know whether prompt caching, which stores repeated prompt content for cheaper reads, applies.

**Step 1: check the length.** Claude Haiku 5.5 has a minimum cacheable prompt length of 512 tokens. An early draft of the instructions measured 380 tokens, too short to cache. After the team added definitions and examples for each category, the block reached 2,000 tokens and cleared the threshold. The count should be taken for Claude Haiku 5.5 itself, because its tokenizer yields approximately 30 percent more tokens than Claude Haiku 4.5 for identical text.

**Step 2: price it.** For prompts up to 100,000 tokens, Claude Haiku 5.5 charges $0.10 per million tokens (MTok) for input, $0.125 for a 5m cache write and $0.01 for a cache read. For the 2,000-token block:

* Uncached input: $0.0002 per call
* One 5m cache write: $0.00025
* Each cache read: $0.00002

These read prices belong to Claude Haiku 5.5; other Claude models have their own rates, and prompts over 100,000 tokens pay $0.05 per MTok for reads.

**Step 3: check the planning horizon.** The model came out on October 7, 2026 and holds the status Active (latest). Its retirement will come no sooner than October 7, 2027, so a caching design built at launch has at least a year of model availability.

**Step 4: avoid hard-coding.** The tagger can ask the Models API for the limits and capabilities of Claude Haiku 5.5 programmatically instead of copying them into constants.